**Questions and answers: showing and returning Claude's thinking**

*What can a Claude API response contain when thinking is active?*
Besides the answer, it can hold thinking blocks and redacted thinking blocks, so response handling should expect both kinds. Summaries and signatures are part of how these blocks work.

*Must the application wait for the whole response before showing anything?*
No. The blocks can be streamed. A support console, for example, can put a summary of Claude's thinking on screen while it is arriving and display the answer after it.

*Is the text on screen what gets billed?*
It is not. `usage.output_tokens` includes the full thinking, so it won't match the visible text. The summary costs nothing to write, and no `display` value changes the bill.

*When does a stream report how much went to thinking?*
The count is `usage.output_tokens_details.thinking_tokens`, and `output_tokens_details` arrives only in the final `message_delta` event. Progress updates count toward `output_tokens` at their full length but are not included in `thinking_tokens`.

*Can the blocks be thrown away once they have been displayed?*
Not if Claude is using tools. Thinking works with tool use, and during a tool loop, where Claude calls a tool and continues from its result, thinking blocks go back to the API from the application. An interface that streams summaries therefore has two jobs: it shows the summary to the user, and it holds on to the blocks for the request that follows.

*Why might an answer stop short in the middle of such a loop?*
`max_tokens` is a hard limit on thinking and text together, and a value that is too low cuts off the answer. Every request in the loop has its own limit.